**Unknown `kid`: forged token or something innocent?**

*Security-minded dev here. My instinct is to refuse any Sign in with Claude ID token whose key ID isn't in the set I fetched. Too strict?*

It is one step too early. The keys that sign these tokens rotate, so the set that you fetched may no longer be current. When no key matches the `kid` (key ID) and `alg` (algorithm) in the token's header, fetch the keys again from the `jwks_uri` in the discovery document and repeat the match. If a key now matches, verify the signature with it. If none does, reject the token. This applies when you verify signatures yourself in the Sign in with Claude beta.